**`PostToolBatch`, `UserPromptSubmit` and `UserPromptExpansion` with `ok: false`**

`PostToolBatch`, `UserPromptSubmit` and `UserPromptExpansion` are Claude Code hook events that handle a rejection from a prompt hook (`type: "prompt"`) in the same way. When the evaluating model returns `ok: false`, the turn ends and the reason appears as a warning line. These three events end the turn on `decision: "block"` regardless of `continue`.